# Decision guide: which adjustment does your Messages API integration need?

Preserved thinking makes the Messages API return an error when the system prompt, tools or messages before a thinking block (Claude's encrypted reasoning record) have been modified. It applies to all API accounts on Claude Fable 5.2 and Claude Mythos 5.2, and to accounts created on or after August 31, 2026 (00:00 UTC) on Claude Fable 5.1, Claude Opus 5.5, Claude Sonnet 5.5 and Claude Haiku 5.5. Integrations that rewrite earlier turns mid-conversation are the ones that may need work.

**Does your code shorten long conversations on the client?** Move to Compaction (beta). It can summarize older turns while leaving the most recent ones word for word, and it can prepare the summary in the background while your agent continues its task. It replaces client-side compaction, probably the most frequent reason an integration has to change.

**Does your tool list change during a session?** Use mid-conversation tool changes (beta), which add or remove tools without editing earlier turns.

**Does your code inject system reminders?** This pattern may also need adjustment. Check whether the injection alters anything that precedes a thinking block you send back.

**Do you need requests to succeed before the rework is finished?** Opt in to dropping the affected thinking blocks. The request goes through, the model doesn't see those blocks, and the response lists what was dropped. Output tokens can rise significantly, so use this only until the update is done.

Availability of these features on Amazon Bedrock, Google Cloud Vertex AI and Microsoft Foundry should be checked for each one.